In the middle of an afternoon session, an analyst notices that MCP servers, which Claude Code connects to through the Model Context Protocol, have stopped loading. He touched no settings. Unknown to him, the company's administrator had just added a `managed-mcp.json` file while his session was open.

Claude Code 2.1.326 (November 16, 2026) added a message for this moment: it explains why MCP servers stop loading when an administrator adds `managed-mcp.json` during a session. The analyst can read the cause in Claude Code instead of debugging his own configuration.

The same release changed how a file added mid-session takes effect. It may apply at the next check, and open sessions need a restart for it to apply in full. The analyst should restart his session, and the administrator should tell others with open sessions to do the same.